Knowledge workers often lose whole days to wrestling with spreadsheets, formatting documents and building presentations, which leaves little time for spotting opportunities or shaping the narrative. In the Claude app, that manual work can be handed to file creation, the feature through which Claude produces or changes a spreadsheet, document, presentation or PDF and returns it for further edits. For Team and Enterprise plans, "Configuring network access" is the place to read more about security for code execution and file creation.